Earlier work became portable into third-party (3P) deployments of Claude Desktop on 2026-08-11, with v1.28929.0. Users could import Chat, Code, and Cowork sessions held by another Claude install on the same computer or in an app data folder they picked, along with Claude Code sessions from the terminal and a data export from Claude.ai. The place to do it was Settings > Import. This history import works when `claudeAiImport.enabled` is `true`.